**Removing a finished batch from the command line**

With an API key and a batch ID in shell variables, you can remove a Message Batch from the Claude API once it has finished processing (cancel it beforehand if it's still in progress). The ID ends the URL, the key goes after `Bearer` in the `Authorization` header, and the example sets `anthropic-version` to `2026-10-21`. Together they form this curl call to the Delete a Message Batch endpoint:

```bash
curl https://api.anthropic.com/v1/messages/batches/$MESSAGE_BATCH_ID -X DELETE \
    -H 'anthropic-version: 2026-10-21' \
    -H "Authorization: Bearer $ANTHROPIC_API_KEY"
```